**fal and fal Agent: The Platform and the Agent Built on It**

The Claude Marketplace lists fal under the category "Generative media platform" with the label "Powered by Claude." Generative media means images, video, sound and 3D content produced by AI models. Two related names appear in fal's listing, and they refer to different layers.

The first layer is fal itself. According to its listing, fal is a platform for creating and scaling AI applications that work with images, video, audio and 3D.

The second layer is fal Agent, a creative agent that runs on Claude and is built on top of the fal platform. It reaches leading generative media models through fal's API, and the listing introduces it as "your AI creative partner." The agent is what a creative team talks to, and the platform's API is how the agent gets to the media models.

fal describes the agent's purpose in terms of briefs. A brief is a written statement of what a piece of creative work should achieve. Working in natural language, fal Agent helps teams carry a brief through to finished content. It does this by orchestrating multi-step workflows, meaning that it coordinates a sequence of steps in which assets are generated, edited and refined.

Generation covers the same four media types as the underlying platform. With leading generative models, fal Agent can create:

- images
- videos
- audio
- 3D content